Tomasz builds a report generator in Rust for a shipping company. Some long answers from Claude stop at a limit partway through, and his workaround is to paste the partial text into a new request and ask for the rest.

Resumption in the Anthropic SDK for Rust covers this case. Version 0.5.0, released on 2026-12-22, added support for resumption and server timeouts. Resumption continues a response that stopped at a limit, and it takes two steps: send the `resumption-2026-10-08` beta and enable `resumption`. It is a beta feature, so the beta value is part of the request.

The same release addressed a second worry of his, which is how much time the server spends on one report. The `server_timeout_minutes` setting determines how long the server works on a request. Tomasz needs version 0.5.0 of the Rust SDK for both.